Large tool catalogues need not be declared in full at the start of a Claude API conversation when most entries will go unused. Not-yet-enabled tools stay out of `tools`, as do tools from an MCP server or plugin that hasn't connected and tools awaiting a permission. Appending one later as a regular tool is ruled out under preserved thinking (Opus 5.5+, Sonnet 5.5+ and other models with the check). Instead it is appended with `defer_loading: true` on the turn it becomes usable, and an appended `role: "system"` message announces it through a `tool_addition` block (beta `mid-conversation-tool-changes-2026-07-01`).